**Q: Qlik for Claude: read-only, I assume? Answers questions, builds nothing?**

That assumption is wrong. The Qlik listing in the Claude Marketplace, which connects Claude to a Qlik Cloud tenant, describes both asking and building. On the asking side, you can query and filter data with natural language. On the building side, you can put together dashboards by creating sheets, charts and KPIs. The listed tool names reflect this: `qlik_create_sheet` and `qlik_add_chart` concern dashboard content, while `qlik_add_filter` and `qlik_clear_selections` concern filters and selections. A dashboard made through the integration is built from those sheets, charts and KPIs.